Logs from a ski resort's concierge bot show an extra call after some declined questions on busy mornings. The bot sends `speed: "fast"` (fast mode) requests and uses client-side fallback: the Python SDK's `BetaRefusalFallbackMiddleware` resends a refused request to another model. Its entry lists only a model.

An entry without `speed` retries at `"fast"`. What follows depends on the result:

- On a model with no fast mode, the retry returns a 400 error.
- If the retry gets a 429 or 529 error instead, the middleware sends it once more without `speed`. That is the extra call in the logs.

An entry that explicitly sets `"fast"` stays fast only. To retry at standard speed from the start, write the entry as `{"model": model, "speed": None}`.